Claude Mythos 5.2 and Claude Fable 5.2 narrow the advisor choice for any Claude Managed Agents (beta) agent that runs on them. The advisor, the model consulted mid-turn by the primary thread, must be `claude-fable-5-2` or `claude-mythos-5-2`. When an agent is moved to either model, the advisor's `model` has to be set to one of those IDs, for example:

```json
"advisor": {"type": "enabled", "model": "claude-mythos-5-2"}
```